At a travel booking company, the person maintaining Claude's link to the fares database sees beta markings on the settings page and assumes that everything must be rebuilt. That may be wrong. For an MCP tunnel in Claude Enterprise, the path is chosen by the banner or token on its page in **Organization settings > Tunnels**, not by the **Beta** badge.

The message "Use connect tokens for this tunnel", or a **Beta token**, points to one of two starting points:

- **A `3.0.0-alpha` release of the Helm chart:** follow the procedure for upgrading an alpha release.
- **Release 3.0.0 or later, upgraded from alpha:** follow the normal upgrade to a new release.

The banner "This is a beta tunnel" is the sign that calls for replacement. In all three cases, the research preview checks come first: access, Tunnels API key, IP allowlist and Beta token.